**I turned off Allow Auto mode, and users still see it**

*Disabled Allow Auto mode for our Claude Desktop on 3P deployment. A user says Auto mode is still there. Also, does the setting cover only the Code tab?*

The change takes effect for a user once that person quits Claude Desktop and opens it again, so ask your user to do that. As for scope, switching off **Allow Auto mode** (`autoModeEnabled`) takes Auto mode out of both the Claude tab and the Code tab.

Allow for the restart if you're disabling Auto mode because Claude Code's built-in safety check ends on February 16, 2027. That check reviews Claude's Auto mode actions when the model provider doesn't, and each user has to reopen the app before Auto mode disappears for them.